**Missing effort levels or extended thinking on a pinned model**

When Claude Code runs a model pinned by an Amazon Bedrock ARN or a custom deployment name, effort levels and extended thinking may be unavailable. The cause is that Claude Code switches such features on by pattern-matching the model ID, and provider-specific IDs often match nothing. Declaring the features explicitly replaces that detection, but the list must be complete, because anything omitted gets disabled for that pinned model. The declaration goes in the model's `_SUPPORTED_CAPABILITIES` variable, for example `ANTHROPIC_DEFAULT_SONNET_MODEL_SUPPORTED_CAPABILITIES`.